A C# program that needs to print the ID of every available Claude model does it in two steps with the Anthropic C# SDK. First it awaits a page of results, and then it iterates asynchronously over all the results, reading `ID` from each one. The first step is the Models API method `client.Models.List()`, and the second is `page.Paginate()` inside an `await foreach` loop.

```csharp
var page = await client.Models.List();
await foreach (var m in page.Paginate())
{
    Console.WriteLine(m.ID);
}
```